**The `type` inside a plugin's `owner` object**

Each plugin returned by the Claude Enterprise Plugins API carries an `owner` object, and its `type` records whose marketplace (plugin container) holds the plugin:

```json
"owner": { "type": "organization" }
```

The value `organization` means the API can manage the plugin and installation settings decide who can use it. One exception applies: if its marketplace is synchronized from Git, the API can neither upload to the plugin nor delete it. The value `user` places the plugin in a single member's personal marketplace, where shares determine access.